Even a small PowerPoint request, such as aligning, falls within the scope of one skill in the Claude marketplace, according to that skill's own description. It is meant for any request about a presentation, deck, slides or a .pptx file, however minor. The skill is "auxi", part of the Auxi plugin, which pairs it with the auxi connector and needs the auxi add-in running in PowerPoint for most tools.